Before participants in a Zoom Video SDK session on Windows can hear custom audio, it has to pass through `IZoomVideoSDKAudioSender::send()`. Working backward, that call is preceded by `IZoomVideoSDKVirtualAudioMic::onMicInitialize()`, and before that the sound must be PCM (uncompressed samples) at 16 bits and 32000 Hz. The starting point is a file, a text-to-speech (TTS) engine or generated audio. The Zoom plugin's Send Raw Audio example calls this sequence the audio injection flow.